**Question:** I decoded the ID token that my app got back from Sign in with Claude. Its header has fields called `alg` and `kid`, and I've never worked with these tokens before. What are those two for?

**Answer:** They tell you how to check the signature. `alg` names the algorithm that Anthropic used to sign the token, which is either ES256 or RS256. `kid` names the key that produced the signature. A verifier uses the pair together: it fetches the keys from the `jwks_uri` in the discovery document and picks the one whose `kid` and `alg` both match the header. `alg` is also the first value to read when a library rejects a token. Signing in with Claude is a Beta Service, so its behavior can change.